Seconds spent executing tools belong in the total when the question is how long a Claude application takes to finish a task. If a task involves three model calls with two tool runs between them, all five steps fall inside the measured interval, which closes only when the task is done. The latency metric with this scope is called time to last token, or TTLT.